A nonprofit on a Claude Enterprise plan posts a weekly chat digest of its twenty newest plugins. The developer passed `limit=20` in the Python SDK, yet the digest listed every plugin the organization owns.

The Plugins API returns results in pages, and where the SDK or the `ant` CLI fetches further pages automatically, `limit` sets the page size, not the total. The same holds for `Limit` in C# and Go and `.limit()` in Java and Rust. To cap the total, the loop has to stop itself:

```python
client = anthropic.Anthropic()

plugins = client.organization.plugins.list(owner_type="organization", limit=20)
for count, plugin in enumerate(plugins, start=1):
    print(f"{plugin.id}: {plugin.name}")
    if count == 20:
        break
```

This call lists plugins in the organization's own marketplaces, newest first, so the first twenty are the ones the digest wants.